Priya runs operations for a small furniture workshop, and she wants a picture of how an order moves from quote to delivery. She already uses Vani and would like to work on it from a conversation with Claude.

The plugin that fits is Vani by Zoho, listed in the Claude marketplace at claude.com/marketplace/plugins/vani. Its listing sums up the purpose in one line: "Create diagrams, visualize workflows, and manage Spaces in Vani." Priya's order process falls under the second of those three jobs, visualizing workflows. The same plugin also covers drawing diagrams and managing Spaces, a Space being where content such as diagrams, text and boards takes shape in Vani.

To get started, she opens the listing page and selects "Add to Claude", which opens in a new tab.